**Q: Go tool runner: where's the setter for raising the token limit mid-loop?**

Assign to a field. The beta tool runner in Anthropic's Go SDK, which automates the tool-calling loop for the Claude API, keeps its request parameters in a public field named `Params`. Whatever you change on `runner.Params` between two `NextMessage(ctx)` calls takes effect on the following API request. This loop, over a `runner` built with `client.Beta.Messages.NewToolRunner`, raises the output limit after a response arrives:

```go
for {
	message, err := runner.NextMessage(ctx)
	if err != nil {
		log.Fatal(err)
	}
	if message == nil {
		break
	}

	runner.Params.MaxTokens = 2048
}
```

The request that follows the assignment goes out with a limit of 2048 tokens. The Go runner still appends the assistant message and tool results as usual.